Before retiring an old internal server, operations lead Nadia has to find out which of her construction firm's agents connect to it. She also wants to separate the skills her team wrote from Anthropic's.

List Agents (`GET /v1/agents`) in the Claude API's Managed Agents beta shows both. In Anthropic's example response, an agent's `skills` entries have `skill_id`, `type` and `version`. Each entry in `mcp_servers`, the agent's MCP servers, has a `name`, `"type": "url"` and a `url`:

```json
"skills": [
  {"skill_id": "xlsx", "type": "anthropic", "version": "1"},
  {"skill_id": "skill_011CZkZFNu9hAbo3jZPRgTmx", "type": "custom", "version": "2"}
],
"mcp_servers": [
  {
    "name": "example-mcp",
    "type": "url",
    "url": "https://example-server.modelcontextprotocol.io/sse"
  }
]
```

Nadia searches the `url` values for the old server's address. She sorts skills by `type`: `anthropic` marks an Anthropic skill such as `xlsx`, while the `custom` skill has an ID prefixed with `skill_`.